A controller at a software company received a token payment whose recorded dollar value is a little below the amount on the customer's invoice, and he wants the invoice to close fully. The tres-invoice-bill-matching skill in the TRES Finance plugin for Claude Code handles this as fiat alignment. It has Claude compare the `fiatValue` of the sub-transaction (the matched leg of the blockchain transaction) with the `origAmount` of the invoice or bill.

There are three cases. If `fiatValue` differs from `origAmount`, as it does here, Claude asks: "Align tx fiat value from $X to $Y so the AP/AR closes fully? (y/n)". If `fiatValue` is null or 0, Claude says the transaction has no fiat value set and asks whether to align it to `origAmount`. Neither question has a default answer, and both require an explicit yes. If the values match, Claude skips the step.